**Q: What's the short version of MCP's SEP-2106? Does it break my existing tools?**

SEP-2106 relaxes the rules on three tool fields in the Model Context Protocol (MCP): `inputSchema`, which describes a tool's arguments, `outputSchema`, which describes its output, and `structuredContent`, which carries the JSON result. The goal is to let MCP servers draw on the expressiveness of JSON Schema 2020-12. The proposal was designed to do this while remaining backward compatible with existing implementations, and it works by loosening restrictions. It was created on 2026-01-06 and has Final status. Because a Final SEP records the design as accepted and omits later changes, confirm present-day requirements in the current MCP specification and its changelog.